Letting innovation proceed while keeping risk under control takes policies that weigh protection against productivity. Access controls, usage guidelines, quality standards, and compliance protocols are four critical components of the structure that holds those policies. That structure is the AI governance framework, which Anthropic treats as critical to any enterprise AI transformation in "Step 1: Lay the foundation," a chapter of its Enterprise AI Transformation Guide.